# Tool policy in Claude for Government connectors

A connector in Claude for Government delivers an MCP (Model Context Protocol) server to Claude products, and the server publishes tools that Claude can call. The administrator governs those tools under **Tool policy** in the connector wizard, where each tool is switched on, switched off, or left unlisted. On Claude Desktop, the three states behave differently.

**Switched off.** The tool is blocked and Claude cannot use it. Blocking takes a deliberate entry: the tool has to be listed and then switched off. Omitting a tool from the list does not block it.

**Switched on.** The tool is available, and it needs approval every time Claude uses it. Members get no option to approve it lastingly. They also can't change the setting, since the tool's permission control is locked; hovering over the control shows **Permission set by your admin**.

**Unlisted.** The organization has no rule for the tool, so the policy neither blocks it nor forces a prompt. Whether Claude asks first is decided by the member's own choices, and those choices can include a lasting approval. An administrator returns a listed tool to this state by removing its row.

It follows that switching an ordinary tool on imposes a rule that an unlisted tool doesn't have, namely approval on each use.

One kind of tool is an exception. A tool marked with the **Widget tool** badge is built for the connector's widgets, which are the interactive pages that the connector shows in Claude Desktop. Switching on a badged tool makes Claude Desktop handle it as it handles an unlisted tool.